`bedrock-runtime.us-east-1.amazonaws.com` and `aiplatform.googleapis.com` are examples of the cloud provider endpoints that a Claude Code self-hosted runner may need on port 443. Such endpoints handle model requests, model lookups and renewing credentials. They are required only when the runner sends model requests to Amazon Bedrock or Google Cloud's Agent Platform. A runner is the process that executes cloud sessions inside your network in a self-hosted environment, a public beta on Team and Enterprise plans.